`retrying` is the type to look for when detecting retries on a self-hosted Claude Managed Agents server. It appears in the `retry_status` field of a `session.error` event; Java and PHP name the field `retryStatus`, while C# and Go name it `RetryStatus`. Session status gives no such signal. It stays `running` throughout a retry, and `rescheduling` never appears, so a filter on that status returns nothing.